# Pre-launch checklist for a multi-cloud rollout of thinking titles

A product that calls Claude through several providers wants the same status line everywhere while the model reasons. Thinking titles supply that line: short descriptions of Claude's current work, streamed during thinking. Work through these checks before enabling them.

- [ ] **Confirm the API.** Every route must use the Messages API, which is the only API with titles on any platform.
- [ ] **Record the maturity level.** All platforms that offer titles offer them as a beta, and each request sends `thinking-display-titles-2026-12-01`.
- [ ] **Clear the Claude API and AWS routes.** The Claude API, Amazon Bedrock and Claude Platform on AWS list the beta for "All models".
- [ ] **Single out `bedrock-runtime`.** That Amazon Bedrock endpoint does not share the "All models" entry. It has an explicit list of models, so compare each deployed model against it.
- [ ] **Clear the Google Cloud routes.** Claude Models on Google Cloud comes in an Anthropic managed variant and a Google managed variant. Both carry the beta on the Messages API for "All models".
- [ ] **Clear the Microsoft route.** Microsoft Foundry has the same entry: beta, Messages API, "All models".
- [ ] **Check the model generation.** Titles work on Claude 4 and later models, with adaptive thinking or extended thinking.
- [ ] **Note the data-handling status.** For `/v1/messages` requests with `display: "titles"`, the feature is eligible for zero data retention, and restrictions apply to Covered Models. It is not eligible for HIPAA. The two statuses are independent entries, so eligibility for the first says nothing about the second.
- [ ] **Keep a placeholder in the interface.** A thinking block can have several titles or none, so show your own indicator until one arrives.